**Does flipping the off switch empty the drawer?**

Two developers of a food-truck locator disagree. Their organization stopped using the security sign-off screen in claude.ai and turned it off. One says the old entries went away with it, and the other wants to look one up.

Neither gets what they expect. The screen is the Security posture page, and the entries are attestations, records of how the organization stands on a security control. While Security posture is turned off or not available to an organization, Anthropic keeps each attestation's fields (such as value, time and attester's account) and its comment, the written answer saved with it. During that same time, nobody can see or clear attestations or comments on the page.

The entries therefore exist but are out of reach there. Any reading or clearing on the page has to happen while Security posture is on and available.